**Q: The built-in `gh api` on a Claude Code self-hosted runner is always available, whatever my settings say. Yes?**

A: No. Claude Code 2.1.328 changed the self-hosted runner so that its built-in `gh api` is off by default in one situation: where settings guard Claude's GitHub tools by name. If your settings do that and you still want the built-in `gh api`, turn it on with this option:

```
--use-anthropic-gh true
```

The changed default is tied to that condition, so check whether your settings guard Claude's GitHub tools by name when the built-in `gh api` is missing.